**Q: A coworker said we can "just ask Claude in Slack" now. What is that, exactly?**

That's Claude Tag. It puts Claude in your organization's Slack channels, with access governed by your admins. When a problem comes up in a channel, someone tags `@Claude` into it, describes the work, and gets the results back in the same thread. Picture a teammate posting that checkout has felt slow all morning: another person replies, tags `@Claude`, and asks it to find the cause, and Claude answers in that thread. Claude Tag is offered on Team and Enterprise plans, and your organization has to pair its Slack workspace with its Claude organization before anyone can use it.